**List Slack Workspaces (Claude Tag API, beta)**

```
GET /v1/organizations/claude_tag/slack_workspaces
```

List Slack Workspaces returns the Slack workspaces that the organization owns and that are set up for Claude Tag, newest first by `created_at`. Passing `slack_workspace_id` narrows the request to one workspace, found by its Slack identifier: `data` contains it, or is empty if it has not been set up. A workspace belonging to a Slack Enterprise Grid that the organization has connected returns 404 until it is set up.